**Q: Syllabus for the "Claude on Google Cloud" course?**

The Claude Academy course "Claude on Google Cloud" has eight topic modules, in this order:

1. Accessing Claude with the API
2. Prompt evaluation
3. Prompt engineering techniques
4. Tool use with Claude
5. Retrieval Augmented Generation
6. Features of Claude
7. Model Context Protocol
8. Agents and workflows

A Final assessment follows the eighth module. The sequence starts with API access through Google Cloud's Vertex AI, continues with evaluating and writing prompts, and reaches agents last.